# Design note: when Claude Code changes models itself under `availableModels`

The `availableModels` allowlist, set by administrators in managed or policy settings, limits the models users select. Claude Code also switches models on a user's behalf, and it avoids excluded models in most of those cases, though not all.

## Switches that respect the list

* **Fallback model chains** lose any entries outside the allowlist.
* **Plan-mode upgrades** to an excluded model use an allowed version or stay on the session's model.
* **Fast mode** is refused if the session would end up on an unlisted model. The `/fast` command reports that the model "is not in your organization's allowed models".
* **`CLAUDE_CODE_AUTO_MODE_MODEL`** is ignored when it names a blocked model. Claude Code then picks the model for auto mode classifier requests as though the variable were unset.

## Switches that can leave the list

* **Automatic model fallback** moves the session only to an allowed model or to the user's Default model.
* **Availability fallback** on Amazon Bedrock, Google Cloud's Agent Platform, and Microsoft Foundry may pick a replacement that a prefix-matched allowlist doesn't include. Adding `enforceAvailableModels` to managed settings keeps the replacement on the list.
* **The auto mode classifier**, in Claude Code v2.1.210 or later, changes models when the allowlist excludes the default classifier model. Requests that would have used it go to the session model, and in Fable sessions they go to an Opus model. On providers other than the Anthropic API, that Opus model is the one set in `ANTHROPIC_DEFAULT_OPUS_MODEL`, or otherwise Opus 5, chosen without checking the allowlist.